`CLAUDE_STREAM_FIRST_BYTE_TIMEOUT_MS` sets how long the first attempt of a Claude Code streaming request waits for response headers. It takes effect when set to 1 or more. Claude Code clamps the value to between 10 seconds and 30 minutes, then adds one second for every 32KB of request body. In a Claude apps gateway session, the first-byte deadline runs only if you set this variable to `1` or more. Before v2.1.307, Claude Code ignored the variable in Claude apps gateway sessions.